`anthropic-java`, the core library of the Anthropic Java SDK, requires Java 8 or later. Its API calls do not vary with the JDK: a line such as `client.messages().create(params)` is written identically on every supported version. The Java 8 minimum describes the core library; the client-side MCP add-on, `anthropic-java-mcp`, has a Java version requirement of its own that should be checked separately.